Six data points share the top left corner of an initiation report's first page under the template in Anthropic's equity-research plugin. They are the Rating (such as OUTPERFORM, NEUTRAL or UNDERWEIGHT), the Price with its date, the Target Price, the 52-Week Range, the Market Cap and the Enterprise Value. The last two use the form `$[XX.X]B`, in billions of dollars. The initiating-coverage skill's report template, in the anthropics/financial-services repository, calls this block the rating box.